Questions about how API activity is logged, or about which security controls protect the APIs underneath Claude Code, are answered in a set of compliance artifacts. Since Anthropic's APIs are the foundation Claude Code is built on, those API-level details are the ones to read. The artifacts are found at trust.anthropic.com, which is the Anthropic Trust Center.